# How to Manage RBAC Group Membership with the Claude API

The Claude API's beta organization endpoints let a caller see and change which Users belong to an RBAC Group in a Claude Enterprise tenant. In the paths below, `{rbac_group_id}` is the group's ID and `{user_id}` identifies a User.

**Before making changes.** Consider where the group came from. If an identity provider provisioned it, its source type is `"scim"`, and its membership cannot be modified via the API. That rule covers both adding and removing Users.

**1. See who is in the group.** This request lists the group's members:

```
GET /v1/organizations/rbac_groups/{rbac_group_id}/members
```

**2. Add a User.** The same path, called with `POST`, puts a User into the group:

```
POST /v1/organizations/rbac_groups/{rbac_group_id}/members
```

**3. Remove a User.** Removal uses `DELETE` and names the User at the end of the path:

```
DELETE /v1/organizations/rbac_groups/{rbac_group_id}/members/{user_id}
```

**Recognizing a missing group.** The RBAC Groups API defines an error with the code `rbac_group_not_found`, which has HTTP status 404. It signals that the RBAC Group is not one of the organization's groups. The error's `details` field holds a `BetaRBACGroupNotFoundErrorDetails` object, and that object repeats the code in its own field:

```
error_code: "rbac_group_not_found"
```